A construction project manager asks for his morning summary on a day when the company's task tracker is down. Chat and email are working. He wonders whether he will get nothing, or a summary that silently leaves something out.

Neither is what the digest skill in Anthropic's Enterprise Search plugin prescribes. If any source fails or is unreachable, the skill tells Claude to say which one could not be reached and to list those that were included, using this note:

```
Note: Could not reach [source name] for this digest.
The following sources were included: [list of successful sources].
```

The instruction is explicit: "Do not let one failed source prevent the digest from being generated." Claude is to produce the best digest possible from the available sources. The manager's digest would cover chat and email and state that the tracker is missing.